**Creating, updating or deleting Zoom meetings deterministically**

When a task calls for deterministic create, read, update and delete (CRUD) operations on Zoom meetings, those operations should not be presumed to be available on the current Zoom MCP surface, which Zoom hosts for Model Context Protocol clients. Guidance in the zoom-mcp skill of the Zoom plugin for Claude, kept in anthropics/knowledge-work-plugins, directs such work elsewhere in the same plugin: to its REST API skill.